Protected resource metadata has two jobs when you accept workload authorization grants, the beta, by-request JWTs for agents in Claude Managed Agents. First, if it lists several authorization servers, Anthropic uses the first. Second, it supplies the value that Anthropic sends in the token request's `resource` parameter, such as `https://mcp.example.com/mcp`. Before issuing a token, the authorization server must check that this value identifies an MCP server that the customer, the organization running the agents, is allowed to use.